**`maxResults` and `nextPageToken` on `/rest/api/3/search/jql`**

`maxResults` on Jira Cloud's issue search endpoint, `/rest/api/3/search/jql`, defaults to 50 and can go up to 5000 when only `id`/`key` is requested. The response has this shape:

```
{issues, isLast, nextPageToken}
```

Passing `nextPageToken` back continues the search, and the token is absent on the last page. No total count is returned. These details are documented in the `jira-api` skill of the Jira plugin in Anthropic's anthropics/claude-tag-plugins repository.